An overview of recent memory curation activity in a Claude Managed Agents workspace comes from one listing operation. It covers dreams (the research-preview jobs that reorganize memory stores), skips those that were archived, and puts the newest at the top. A page holds 20 dreams unless `limit` says otherwise, up to a maximum of 100, and the `page` cursor moves through the rest. In the Python SDK the method is `client.beta.dreams.list`:

```python
for listed_dream in client.beta.dreams.list(limit=100):
    print(listed_dream.id, listed_dream.status)
```